A feature flag in a tabletop-wargame referee bot toggles how Claude Opus 4.6 reasons: one position gives it a fixed allowance, the other lets it decide when to think. The developer flips the flag often while comparing rulings and notices that the request right after a flip doesn't get a cache hit on the long rulebook prompt, whichever way the flag moved.

The two positions are extended thinking, `thinking={"type": "enabled", "budget_tokens": 10000}`, and adaptive thinking, `thinking={"type": "adaptive"}`. Thinking settings are part of the cached prompt, so on Claude Opus 4.6 and Claude Sonnet 4.6 the next request misses the prompt cache both when moving from a budget to adaptive thinking and when returning to a budget. Any return to the budget belongs between turns. The flag's budget position is deprecated on these models and would draw a 400 error on Claude 4.7 and later models.